**Finding Claude Tag's Slack channels, Slack workspaces and bundles in Python**

Slack channels, Slack workspaces and bundles for Claude Tag share one API prefix, /v1/organizations/claude_tag/. A program written with the Anthropic Python SDK reaches them as `slack_channels`, `slack_workspaces` and `bundles`. The three sit together in a beta namespace under the organization resource, and that namespace is named `client.beta.organization.claude_tag`.

```python
claude_tag = client.beta.organization.claude_tag
claude_tag.slack_channels.list(**params)
claude_tag.slack_workspaces.list(**params)
claude_tag.bundles.list(**params)
```